**Three version numbers, one release name**

An MCP tunnel deployment in Claude Enterprise carries several version numbers, because the Helm chart, the proxy image and the tunnel client image are each versioned and each have a digest. When a colleague asks which release you run, the number to give is the Helm chart version, since Anthropic lists every release of the tunnel stack under it. For example, the components shipped on December 15, 2026 are listed as release 3.0.0 because their chart was `3.0.0`.